**Q: No lot number was recorded and our inspection data is old. How does ncr-writeup decide how many parts are suspect?**

Those are two separate cases in the `ncr-writeup` skill of the Claude for Manufacturing plugin. If traceability is incomplete and no lot was recorded, the skill widens the suspect scope of the nonconformance report (NCR), meaning the quantity of parts treated as possibly affected, and explains why the scope had to grow.

If the inspection export is stale or does not cover the production run, the skill says so at the top. Its stated reason is that "A containment scope computed from data that stops before the event is wrong in the dangerous direction." With both problems present, expect a wider scope with its reasoning and a warning about the export placed first.